**Which Claude plugin helps with deal documents like teasers and CIMs?**

That's the investment banking plugin, one of the add-ons in Anthropic's open-source financial services plugins for Claude. On the drafting side, it produces CIMs (confidential information memoranda), teasers, and process letters. It also builds buyer lists, runs merger models, and creates strip profiles.

Because it is an add-on, put the financial analysis plugin in place before it. Financial analysis is the core plugin, and it provides the shared tools and data connectors that investment banking and the other add-ons rely on. Both come from the Financial Services marketplace. A merger model or any other analysis that Claude generates should go to a qualified professional for review before anyone uses it in decision-making.